P-384 is the ECDSA curve to pick for a new certificate authority (CA) on an MCP tunnel in Claude Enterprise. An ECDSA P-384 key meets the key type required by both certificate options: **Your own CA**, which is ECDSA only (with no passphrase), and **Your own server certificate**, which takes ECDSA or RSA of 2,048 bits or larger. P-256 and P-521 are the other named curves accepted for the CA.